**Where a 128K plan is the one to rely on**

Before sizing a batch job above 128K output tokens, check whether the Claude model has a higher ceiling under the extended output batches beta. Nine models with a 128K maximum show no such number. The beta is marked not available for three of them: Claude Mythos Preview, Claude Sonnet 5.6 and Claude Opus 5.6. The remaining six, versions 5, 5.1 and 5.2 of both Claude Fable and Claude Mythos, have no ceiling listed for it.